An event-ticketing company is drafting the architecture for a support agent on Claude Models on Google Cloud (Anthropic managed). The draft assumes three things: callbacks from the agent service to the company's server, API call traces in its monitoring tool, and extra control over thinking blocks.

None of the three can be assumed on this platform. Managed Agents webhooks are unconfirmed, meaning not verified either way. Thinking block-binding controls (`thinking.block_binding` plus `input_transformations`, a beta named `thinking-binding-controls-2026-08-01` on the Claude API) are unconfirmed too. OpenTelemetry tracing of API spans (destinations) is available only if the API tracing documentation page names this platform.

For an unconfirmed feature, the team checks its documentation page. When there is no page, or the page doesn't name the Anthropic-managed platform, they mark the feature as unconfirmed in the plan and test it before any code depends on it.